**What exactly happens to each resource when I tear down the Managed Agents quickstart?** *I'm writing our runbook and want the wording accurate for both the agent and its sandbox.*

The two outcomes differ, so give them separate lines. With the Anthropic Terraform provider (in beta), `terraform destroy` does the following:

- An `anthropic_beta_environment`, the cloud container where the agent's tools run, is deleted.
- An `anthropic_beta_agent`, the bundle of model, system prompt and tools, is archived and not deleted.

Your runbook should also state the precondition. Deletion protection starts out on, and destroy stops with an error until it's off. Set `deletion_protection = false` in both resource blocks and run `terraform apply` before running `terraform destroy`.